**Q: A colleague keeps calling it the "Skills Over MCP Interest Group", and I see "Working Group" elsewhere. Which is correct?**

Working Group is the current type, and your colleague is using the older one. The Skills Over MCP group was formed as an Interest Group (IG) on 2026-02-01, the date on which its experimental repository was also created. On 2026-04-16 it was converted from an Interest Group to a Working Group (WG). As a Working Group within the Model Context Protocol (MCP) community, it produces specification extensions, reference implementations and coordination artifacts, and it maintains the official Skills extension, `io.modelcontextprotocol/skills`, in the modelcontextprotocol/ext-skills repository.